**We moved to strict tools. Our truncation handler retries only when the last content block is `tool_use`. That still catches every cut-off call, right?**

No. With strict tools in the Claude Messages API, a response that hits the `max_tokens` limit can leave out the cut-off tool call entirely. A test on the last block's type can then miss the truncation, because no partial `tool_use` block is there to find. That test is the pattern for requests without strict tools.

For strict tools, retry with a higher limit after any `max_tokens` stop. In the Python SDK, with `client`, `messages` and `tools` taken from the original request:

```python
if response.stop_reason == "max_tokens":
    response = client.messages.create(
        model="claude-opus-5-6",
        max_tokens=4096,
        messages=messages,
        tools=tools,
    )
```

If the request enables the Resumable Messages beta, follow that feature's `max_tokens` steps instead.